A developer whose Zoom Video SDK integration on Linux must transcribe speech, separate speakers through diarization, or run audio analytics is advised to use raw audio capture. That advice comes from the partner-built Zoom plugin for Claude, which helps plan, build and debug Zoom integrations and is published in the GitHub repository anthropics/knowledge-work-plugins. The plugin offers the pattern only as a minimal place to begin capturing audio and analyzing it downstream. Among the plugin's Linux Video SDK examples, the one giving this guidance is titled "Raw Audio Capture (Linux)".